A site reliability engineer often spends whole afternoons with an AI coding tool, approving one command after another. By the sixtieth request she suspects she is barely reading them, and she asks whether attention really fades like that.

Anthropic's controlled study of Claude Code permissions, reported in August 2026, found that it did among its 1,053 paid testers. In each session one permission prompt was replaced with a clearly dangerous command. Early in a session, testers blocked about 17% of these commands. After 50 or more prior prompts, they blocked about 5%. Claude Code's auto mode, in which a classifier checks each tool call in place of the human, showed no such decline: its block rate stayed flat regardless of session length.